In the assistant-ui × Claude Managed Agents quickstart, closing the tab or navigating away drops only the SSE (server-sent events) response. The agent keeps working server-side, and its reply is waiting in history when the user returns. The stop button in the composer, the box where messages are typed, behaves differently: it sends a real `user.interrupt`. The quickstart's setup guide warns that resending a message to "fix" a slow turn queues a duplicate.